New generator output in anthropic-sdk-rust is merged with hand edits, so an edit to a generated file survives regeneration but can conflict with it. The repository's CLAUDE.md says that where the lines go matters, not how many there are. Changing lines the generator writes, such as a method's parameters or how it builds the request, is likely to conflict the next time the spec changes. Adding a new file, a new method or a block in a method body is usually fine, even when large. Contributors resolving a conflict with a codegen push don't restore code the generator removed.